A free account on 10x Cloud Analysis is what gives a researcher access to 10x single cell analysis through Claude. Anyone holding such an account qualifies, and it is used to authenticate when installing the 10x Genomics integration as an extension in the Claude Desktop App. Members of Team or Enterprise organizations with the Desktop Extension Allowlist turned on, which limits the available extensions, need an Organization Owner to add it first.